**Q: On the Data retention page I see cards called Anthropic managed and Legacy ZDR. I thought those just relocate storage while the workspace keeps its safeguards program. True?**

A: They do more than that. In the Claude Console, selecting either card on a workspace's **Data retention** page takes the workspace off Enterprise Frontier Safeguards (EFS, in beta). ZDR stands for Zero Data Retention, and that card isn't always listed. The **Anthropic managed** card has one more effect to plan for: it can turn Anthropic Human Review back on.

If the Console won't let you select **Anthropic managed**, change your organization's policy for new workspaces first. The page also lets you select another bucket under **Sealed Safety Data storage**, but talk to your Anthropic account team before doing that.